The developer of a hotel-booking assistant is already an Amazon Bedrock customer and wants to try Claude Opus 4.7 this afternoon. She remembers having to ask an account executive for access to the Messages API on Bedrock and assumes a wait is ahead.

That step is gone. Claude in Amazon Bedrock opened to every Amazon Bedrock customer on April 16, 2026. She can get Claude Opus 4.7 and Claude Haiku 4.5 self-serve from the Bedrock console, and her requests go to the Messages API endpoint at this path:

```
/anthropic/v1/messages
```

At that opening, the service covered 27 AWS regions and offered both global and regional endpoints. The endpoint takes the same request shape as the first-party Claude API, so Messages requests she has written before keep their form.